A tracer provider, the OpenTelemetry object that creates spans and passes them to your exporter, has to be registered before the first Anthropic SDK call that you want traced. Late registration is one thing to rule out when the SDK emits no spans. Two more checks follow. Confirm that the latest version of the SDK is installed, for example with `pip install --upgrade anthropic` in Python. Then confirm that the environment variable `ANTHROPIC_OPEN_TELEMETRY` isn't set to `false`.